An OAuth app is the part of signing in with Claude that the developer creates in their Claude Console organization. It is required before an MCP connector can offer Claude as a sign-in option, which is in beta. The developer's server authenticates as this app in one of two ways: with a client secret or with a signed JWT.